Midway through moving a Claude Enterprise MCP tunnel to a new certificate authority (CA), an engineer at a food delivery startup watches setup stop: the tunnel already has two certificates, which is its limit. His instinct is to clear the problem and begin again from step one.

Starting over is the wrong move here. When setup halts at the two-certificate limit during a replacement, don't begin that procedure again. Make room first, by removing one install if two clusters or first hosts each use one of the CAs, or by revoking an unused certificate in other cases. Then resume at the **Run setup** step.

For the rest of the work, the old fingerprint is the one already in your records. The engineer keeps the value he noted at the start and uses it for the steps that remain.